Suppose a Sentry alert fires in production and a shell script should hand it to a Claude Code routine, a prompt with repositories and connectors saved in Claude Code on the web. The script sends one POST request with a bearer token, an API version, a JSON content type, and the alert wording as `text`:

```bash
curl -X POST https://api.anthropic.com/v1/claude_code/routines/$ROUTINE_ID/fire \
  -H "Authorization: Bearer $ROUTINE_TOKEN" \
  -H "anthropic-version: 2026-10-21" \
  -H "Content-Type: application/json" \
  -d '{"text": "Sentry alert SEN-4521 fired in prod. Stack trace attached."}'
```

This is a `curl` call to the routine fire endpoint, which is experimental.